Several terminal tabs, a tmux grid and an overloaded mental list of what to tackle next: that is how Anthropic describes what running agents in parallel probably involved for Claude Code users before May 2026. The feature that Anthropic offers in response is agent view, which puts all of a user's Claude Code sessions in one place.